A property manager's maintenance app prints Claude's repair checklist as it is generated, using non-blocking calls. The developer then fetches the assembled reply on the very next line, while the text may still be arriving.

The Anthropic Java SDK's async accumulation pattern puts a wait before that read. `MessageAccumulator` builds a `Message` from streamed events. The result of `accumulate(event)` chains straight into text extraction, so one lambda records and prints. `onCompleteFuture().join()` then holds the code until the stream completes.

```java
MessageAccumulator messageAccumulator = MessageAccumulator.create();

client.async().messages()
    .createStreaming(createParams)
    .subscribe(event -> messageAccumulator.accumulate(event).contentBlockDelta().stream()
        .flatMap(deltaEvent -> deltaEvent.delta().text().stream())
        .forEach(textDelta -> IO.print(textDelta.text())))
    .onCompleteFuture()
    .join();

Message message = messageAccumulator.message();
```

`client` is an `AnthropicClient`, and `createParams` is the `MessageCreateParams` for the checklist request. The resulting `message` is similar to what the non-streaming API would have returned.